**How to set up a generator-verifier loop**

The generator-verifier pattern pairs an agent that produces output (the generator) with an agent that evaluates it (the verifier). These steps follow Anthropic's April 2026 guidance on multi-agent coordination.

1. **Confirm that the task fits.** Anthropic recommends the pattern when output quality is critical and the evaluation criteria can be made explicit. It lists code generation, where one agent writes code and another writes and runs tests, along with fact-checking, rubric-based grading, compliance verification, and any domain where an incorrect output costs more than an additional generation cycle.

2. **Define what verification means.** A verifier is only as good as its criteria, and one told merely to check whether output is good will rubber-stamp whatever the generator sends. According to Anthropic, the most common failure is implementing the loop without this definition, which creates the illusion of quality control without the substance. Anthropic calls this the "early victory problem."

3. **Wire the loop.** The generator receives the task and passes its initial output to the verifier. The verifier either accepts the output as complete or rejects it with feedback, which goes back to the generator for a revised attempt.

4. **Set the stopping conditions.** The cycle ends when the verifier accepts the output or the maximum number of iterations is reached. The cap matters because a generator that can't address the feedback leaves the system oscillating without converging.

5. **Choose a fallback.** Anthropic pairs the iteration limit with a fallback strategy, such as escalating to a human or returning the best attempt with caveats, to prevent an infinite loop.